**Q: Writing my own runner for a claude-api skill eval. I only track one score, so can `grade` just be `0.9` or `"pass"`?**

No. Even with a single metric, the report displays scores only when each result's `grade` is a dict of the form `{metric_id: number}`, mapping a metric's id to a numeric value. For a metric with the id `accuracy`, a result carries this:

```json
{"grade": {"accuracy": 0.9}}
```

A bare number, a string or any other shape leaves the scores undisplayed. In the full viewer built by `build-report.mjs`, the metric columns of the Eval table show dashes. In the lite report built by `build-report-lite.mjs`, that variant's column is blank. If you see either symptom, change the runner's `grade` output and run the builder again.